A strategy consultant has been asked whether a target company can keep growing and whether its buyers will stay. In the `dd-checklist` skill, which sits in the private-equity vertical plugin of Anthropic's anthropics/financial-services repository, these questions belong to commercial due diligence, a workstream with six items.

Market size and growth is assessed through TAM/SAM/SOM, the total, serviceable and obtainable layers of a market. Competitive positioning and market share follow. Customer analysis looks at concentration, retention and NPS (net promoter score), which speaks directly to whether buyers will stay. The remaining three items are pricing power and contract structure, sales pipeline and backlog, and go-to-market effectiveness. The skill's sample tracking table shows customer interviews as a Commercial item with priority P0, status In Progress and the note "3 of 10 complete".